**The two-session design**

The two-session design in Claude Managed Agents (beta) runs the reading work and the acting work in separate sessions, each with its own environment and vault. Your application connects them and passes only fixed fields, such as an order ID. This isolates more strongly than one multiagent session, in which all agents share the sandbox, its files, and the vault credentials, and only their tools and conversations are separate.